An MCP (Model Context Protocol) client or server that already supported Roots, Sampling or Logging could keep its existing behavior unchanged during the deprecation period and cease using the features when they were taken out. Because the three features were already built into many clients and servers, this deprecate-then-remove route was seen as causing less disruption than a move to extensions. The argument was made in SEP-2577, the deprecation proposal created on 2026-04-14.